**Before client calls I usually have a bunch of tabs open and I'm scrolling through PDFs to remember what's in someone's estate. A colleague mentioned the Wealth.com plugin for Claude. Is it supposed to help with that kind of thing?**

That is the problem it says it addresses. According to its Claude marketplace listing, the Wealth.com plugin lets a financial advisor look up any client in their book, meaning the set of clients they serve, and pull a complete picture of that client's estate in seconds. The listing's own words for the benefit are "no switching tabs, no digging through PDFs." The speed and completeness are the listing's claims about the plugin, which is built for financial advisors and their teams.